Consider three Claude API requests leaving a platform that offers Enterprise Frontier Safeguards (EFS), none of them for an EFS customer. One comes from the platform itself for its own purposes, so it omits the user profile ID and runs through the platform's internal organization. Another is for a customer who has neither EFS nor zero data retention (ZDR), and it belongs in the workspace without EFS. The last is for a customer given ZDR in place of EFS, which sends it to the workspace for ZDR traffic.